**Chat never runs in auto mode, so users get asked before Claude runs a sandbox command, right?**

Not by default. Chat in Claude Desktop on third-party (3P) always uses the default permission mode, yet commands in its advanced file analysis sandbox, the local VM where Claude runs code against attachments, run without an approval prompt unless an admin changes that. A command can upload anything the sandbox can read, such as the conversation's attached files, to a host listed in `allowedEgressHosts`. It can also run what it downloads from one. This network access applies in Claude Desktop 2.42304.0 or later.

For a prompt before each command, set `"Bash"` to `"ask"` in `builtinToolPolicy`, which also applies to tasks and Code sessions.